**`created_at`, `expires_at` and `is_active` on Compliance API key entries**

These three fields appear on each object in the `api_keys` array returned by `GET /v1/compliance/organizations/{organization_id}/settings` in Anthropic's Compliance API. `created_at`, which records when the key was created, and `expires_at` are both date-time strings. `is_active` is a boolean. The excerpt below shows only these fields of an entry.

```json
{
  "created_at": "2019-12-27T18:11:19.117Z",
  "is_active": true,
  "expires_at": "2019-12-27T18:11:19.117Z"
}
```